**Q: Is there an event for someone switching the combined Chat and Cowork experience on or off for our org?**

Yes, the Claude Compliance API has two activity types for it. `org_chat_cowork_unified_enabled` records that the organization's setting for the unified Chat and Cowork experience was turned on, and `org_chat_cowork_unified_disabled` records that it was turned off. Both appear in the activity feed served by `GET /v1/compliance/activities`, and you can ask for just these two through the `activity_types[]` filter:

```
GET /v1/compliance/activities?activity_types[]=org_chat_cowork_unified_enabled&activity_types[]=org_chat_cowork_unified_disabled
```

These differ from `org_cowork_enabled` and `org_cowork_disabled`, which track Cowork itself rather than the unified experience.